**Memory command specifications: what is binding**

The command specifications for the Claude API memory tool describe recommended behaviors and recommended return strings. An example is the file header "Here's the content of {path} with line numbers:". Your handler may return other text when the application calls for it, because Claude 4 and later models read whatever the `tool_result` block contains. The freedom covers wording and has a limit: the client-side implementation must still handle every memory command, and it must still reject paths outside `/memories`.